A nonprofit's grant-writing assistant has two deployments, one calling the Claude API directly and one on Claude in Microsoft Foundry, hosted on Azure. The team has decided that both should run the model inside the United States and is looking for a single matching setting.

The goal is US-only inference, and each platform selects it differently. On the Claude API, with Claude 4.6 and later models, the request specifies `inference_geo: "us"`. For Claude in Microsoft Foundry deployments hosted on Azure, the equivalent is the US Data Zone Standard deployment type, which keeps inference within the United States.

Both routes cost 1.1x standard pricing. Claude Sonnet 5.6 input, normally $2 per million tokens, becomes $2.20. On the Claude API, a request that doesn't ask for US-only inference uses global routing, the default, and pays no multiplier.